Step 1 of the triage checklist in the Token and Scope Troubleshooting guide, part of the partner-built Zoom plugin for Claude in Anthropic's knowledge-work-plugins repository, is titled "Identify Which Token You Are Using". It asks two questions. The first is the app type: Server-to-Server (S2S) OAuth, General App (User OAuth), Chatbot, Meeting SDK or Video SDK. The second is the token itself: a user OAuth access token, an S2S OAuth access token, a bot token or an SDK JWT (JSON Web Token).